**Q: Checking my understanding: if I set a stricter freshness limit than a skill's author did, legal-builder-hub uses mine?**

That is correct. In the legal-builder-hub plugin, part of Anthropic's claude-for-legal repository, users set freshness thresholds at cold-start, the first-run setup interview. A skill author separately declares a `freshness_window` in `SKILL.md` frontmatter, saying how long their verification of the bundled references is good for. The user's thresholds can be tighter than the author's window, and the tighter of the two wins.

Suppose an author declares `freshness_window: 12 months` and your threshold is 6 months. The 6-month limit applies. The author's value works as a ceiling, not a floor, so a user's threshold can clamp it down.